**Q: How does Claude on Google Cloud's Agent Platform decide whether my US or my EU key and bucket apply to a request?**

The Google endpoint that the request is sent to decides it. In the Claude API's beta Google-managed data controls, a user profile's encryption keys and storage buckets are set per region. Region `us` covers the US multi-region endpoint and the regional endpoint of every location whose name starts with `us-`. Region `eu` covers the EU multi-region endpoint and the regional endpoint of every location whose name starts with `europe-`. Note the prefix for European locations: it is `europe-`, even though the region code you use as a map key is `eu`.